# Decision guide: does this belong in the client communications log?

A law student using the legal-clinic plugin from Anthropic's claude-for-legal repository often finishes a client call with several kinds of notes. The `/client-comms-log` skill, which keeps a per-case record of client contacts, is meant for only some of them. These four questions sort the rest.

**Is it legal analysis?** Then it goes in the intake, memo or status files. The skill describes its log as a communication record, holding "facts of contact, not legal strategy." Who spoke, through which medium, for how long and what happened all qualify. A substantive assessment of the client's claim does not.

**Is it privileged, attorney-only or strategic?** The skill does not handle such notes. A student who needs to write down strategic thinking should use the case's internal analysis file and keep it out of the comms log.

**Did the contact establish a deadline?** Log the contact as usual. The skill then directs Claude to offer `/deadlines --add`, the plugin's command for adding a deadline. A remark such as "client said they need to respond by Friday" is the example the skill gives for this trigger.

**Is it a fix to something already logged?** Past entries are not edited, because the log is append-only, meaning that it only ever gains entries. The remedy for a wrong entry is a new entry that refers to the old one and corrects it. The stated reason is that the log's integrity depends on history not being rewritten.

Whatever is left, the plain facts of a contact, is logged with `--add`, the skill's default mode.